"How did the transport plans of these three cities differ over five years?" Mei Ling, an analyst at an urban planning consultancy, gets questions like this often. No single report holds the answer, and she asks her team's developer whether a tool exists for complicated questions whose answers are spread across several files.

The developer points her to LlamaIndex, a data framework for LLM-based applications that benefit from context augmentation. It includes `SubQuestionQueryEngine`, which is used to answer complex user queries that span multiple documents. A worked example is in Anthropic's Claude Cookbooks repository (anthropics/claude-cookbooks): the `SubQuestion_Query_Engine` notebook in the `third_party/LlamaIndex` folder shows how to use `SubQuestionQueryEngine` for exactly this purpose. Mei Ling's question is complex and draws on many reports, which are the two conditions the notebook addresses. It is one of six notebooks there for building LLM applications using Anthropic and LlamaIndex.